An organization whose connection relies on Bedrock Mantle or on a custom Bedrock base URL has an unsupported configuration for console-managed sign-in from the Claude add-in for Excel, PowerPoint, Word, and Outlook. Other organizations need a saved Connection page under Desktop 3P, a provider that satisfies the add-in's requirements, users who hold membership in the organization, and an admin with the Owner or Primary Owner role. These checks come before enabling sign-in for Claude for Microsoft 365 in the Enterprise Admin Console.